The pair of beta headers `managed-agents-2026-04-01` and `dreaming-2026-04-21` goes with one capability on the Claude API: having Claude review an agent's earlier sessions and reorganize its memory. Headers are only part of the setup, since access has to be requested at https://claude.com/form/claude-managed-agents while the capability remains in research preview. Its name is Dreams, a feature of Claude Managed Agents.